**Q: I run a wet lab and have barely touched an AI tool. I assumed a course like AI Fluency for Scientists was meant for bioinformatics people who code. Am I the wrong audience?**

You are squarely in the audience. AI Fluency for Scientists (beta), on Claude Academy, is meant for working scientists in the life sciences, and that covers bench, computational and clinical researchers alike. Prior AI experience is not required.

The format also suits a busy lab schedule. A single lesson runs between 2 and 7 minutes, so you can fit one between other tasks. Most of the lessons are hands-on exercises that you carry out in Claude, which means you learn largely by doing the work yourself.